**Replies that aren't held for a session's next restart**

If a slash-prefixed message to a Claude Code background session fails to arrive, it won't be waiting for the session when it restarts. The same goes for an undelivered answer to a predefined-choice question, provided the session's process is running. Claude Code v2.1.290 made this change, ending the earlier practice of saving those two kinds of undelivered message for the next restart. It applies to peek replies, sent from agent view, the research-preview screen that `claude agents` opens.